**`claude plugin validate` in Claude Code 2.1.77**

`claude plugin validate` is the Claude Code command for checking a plugin. Version 2.1.77 (March 17, 2026) improved it to inspect the frontmatter of skills, agents and commands, along with the `hooks/hooks.json` file. These checks caught YAML parse errors and schema violations.

```bash
claude plugin validate
```